Finding this month's top spenders in a Claude Enterprise organization needs no client-side sorting, because a per-member cost query returns the biggest spender first by default, with a single row for each member. Begin the date range at the start of the month, June 1, 2026 in this example, and ask for user actors grouped by actor. The query goes to the Usage and Cost Analytics API through the Python SDK's `analytics.cost.list`:

```python
client = anthropic.Anthropic()

rows = client.beta.organization.analytics.cost.list(
    starting_at="2026-06-01T00:00:00Z",
    actor_types=["user_actor"],
    group_by=["actor"],
    limit=1000,
)
```